**Q: I'm new to Terraform and I keep getting confused about nesting. What does it actually look like to declare an AWS KMS key for Anthropic?**

The Anthropic Terraform provider's example for the `anthropic_external_key` resource, which manages a CMEK external key config for your organization, looks like this:

```terraform
resource "anthropic_external_key" "example_external_key" {
  provider_config = {
    aws = {
      kms_arn = "arn:aws:kms:us-east-1:111122223333:key/abcd1234-5678-90ab-cdef-000011112222"
    }
  }
}
```

The required `provider_config` argument contains an `aws` object, and that object contains `kms_arn`, the full ARN of the AWS KMS key. Both levels are written with an equals sign and braces. The ARN shown is a sample value, so replace it with your own key's ARN. The example leaves out `region`, which is derived from `kms_arn` when omitted.